**Our admin got pulled into a meeting halfway through the Verification Portal and the linking window closed. Is the Bedrock ZDR setup ruined?**

No. When the 10 minutes for linking the AWS account run out, request access in AWS again.

Other failures at this stage of zero data retention (ZDR) setup on Amazon Bedrock have their own fixes. If the account turns out to be linked to another organization and that organization holds your user profiles, request access again and sign in to it. If that organization doesn't hold your user profiles, contact your Anthropic account team. Do the same if the portal doesn't show the terms.